The happy-path example for the lead-triage skill, in Anthropic's Small Business plugin, gives every ranked lead the same layout. The first line holds the contact's name, company and numeric score, as in the sample "Sarah Chen · Acme SaaS · Score: 78". The next line reports the last activity, with how many days ago it happened and its type, such as "2 days ago (email reply)". A short note then adds context, like lead age or fit with the ideal customer profile (ICP), and recommends a next step.